**We locked down state tightly. Is there any other place where configured values leak out?**

*Experienced with Terraform, new to the Anthropic provider. State access is limited to two admins, but the whole engineering team can browse our build logs.*

Plan output is the second place. With the Anthropic Terraform provider (beta), a plan shows the same configured values that state holds, such as agent system prompts or federation rules. Those values therefore appear wherever a plan gets printed or posted, including CI logs and pull-request comments. Two kinds of values are left out of plans. A value marked as sensitive is hidden from plan output, although state still stores it. A write-only value, such as a vault credential's `token_wo`, is stored in neither plans nor state. Anything else in a plan that your pipeline prints is readable by people with log access.